The datapack-builder skill in Anthropic's Investment Banking plugin treats font color as the first layer of its color scheme for Excel data packs, and it makes the colors of the xlsx skill (used for all Excel file work) mandatory. Blue text, RGB 0,0,255, goes on all hardcoded inputs such as historical data and assumptions, and not on normal text. Black text, RGB 0,0,0, is for all formulas and calculations. Green text, RGB 0,128,0, marks links to other sheets.